**Q: When we set up Claude for Manufacturing, our ops lead didn't know one of the rates, so it went in as a placeholder. My understanding is that quotes still get priced on it, just with a warning. Correct?**

Correct. A marked placeholder is a rate recorded at onboarding, along with its assumption, because the person answering did not know the value. The quote-build skill tells Claude to price on it and to label every line it touches, and the sheet itself, "placeholder rate — not confirmed". The skill's reasoning is that the plant supplied the placeholder and has seen it, so it is the plant's number until the real one arrives. A rate that is not on file at all is handled differently: it blocks the lines that need it.